Browsing the draft MCP schema, a freelance developer spots a note that a capability her client uses is being retired. She is about to tell the client that the capability is officially on its way out as of this week.

Under SEP-2596 (created 2026-04-17, Final), that would be premature. When a Model Context Protocol deprecation SEP reaches Final, the deprecation is only scheduled. The related changes land in the draft specification, in `schema/draft/` and `docs/specification/draft/`. The feature enters the Deprecated state later, when the revision carrying those changes is released as Current, and the minimum deprecation window is counted from that release.

Her accurate message is that deprecation is scheduled and takes effect with the revision named in the notice. Since SEP-2596 is kept as a historical record, the current specification and its changelog show what applies now.